**The 256-tool limit for agents defined in Terraform**

No more than 256 tools may be given to a Claude Managed Agents agent defined with the Anthropic Terraform provider. The cap applies to the total over every toolset, not to each toolset separately. The tool configurations that count toward it are listed in the optional `tools` argument of the `anthropic_beta_agent` resource, for example `tools = [{ agent_toolset_20260401 = {} }]`.